The owner of a small agency wants it to be impossible for Claude to force-push on his interns' machines. One intern suggests the pop-up she already uses, which previews dangerous commands and asks before running them.

That pop-up is the Blast Radius mod for Claude Code, and its README rules it out for this job: "This is a safety net, not a permission system." The mod holds a call and shows what it would change, but it doesn't sandbox the call. After someone presses Proceed, the command runs as written, so an intern who approves a force push gets a force push.

For a hard block, the README says to use permission rules. The owner can leave Blast Radius in place as a preview step and put the prohibition itself in permission rules.